`betas=["context-management-2025-06-27"]` and a two-entry `context_management` argument enable combined context editing (beta) in the Anthropic Python SDK. The web search request below keeps thinking blocks for 2 assistant turns, counting the one in progress. Once the prompt exceeds 50,000 input tokens, the Claude API clears older tool results and retains the 5 most recent tool uses. The thinking strategy has to be listed first.

```python
client = anthropic.Anthropic()

response = client.beta.messages.create(
    model="claude-opus-5-6",
    max_tokens=16000,
    messages=[{"role": "user", "content": "Search for news on battery recycling."}],
    tools=[{"type": "web_search_20250305", "name": "web_search", "max_uses": 5}],
    betas=["context-management-2025-06-27"],
    context_management={
        "edits": [
            {
                "type": "clear_thinking_20251015",
                "keep": {"type": "thinking_turns", "value": 2},
            },
            {
                "type": "clear_tool_uses_20250919",
                "trigger": {"type": "input_tokens", "value": 50000},
                "keep": {"type": "tool_uses", "value": 5},
            },
        ]
    },
)
```